**Giving Claude data versus giving Claude a method**

An organization rolling out Claude has two separate needs. The first is reach: Claude has to get at information held in tools like Salesforce, GitHub, Slack and Google Drive. Connectors meet that need. The second is procedure: Claude has to know how a particular task should be carried out, whether it is a single simple job or a workflow of many steps. Written instructions of that kind are called skills.